**Can't find `max_iterations` among the Messages API parameters**

*New here. A sample agent sets `max_iterations` and calls `generateToolResponse()`. I looked for both among the Claude API's request parameters and came up empty.*

They aren't there because they aren't API parameters. Both belong to the tool runner, a beta helper in the Claude SDKs that drives the tool-calling loop for you. Its control hooks are SDK features: `generate_tool_call_response()` / `generateToolResponse()` for inspecting a tool result, `max_iterations` for bounding the loop, and the take-over, where your code sends the assistant message and tool results itself.

Look for them in your language's SDK repository rather than the request body. Names and behavior vary by SDK; Go, for example, has no take-over.